**`BOOption` permission and webinar fields**

`BOOption` is the Zoom Windows Meeting SDK struct that holds breakout room settings. Three of its fields are participant permissions: `IsParticipantCanChooseBO`, which lets participants self-select a room, `IsParticipantCanReturnToMainSessionAtAnyTime`, and `IsAutoMoveAllAssignedParticipantsEnabled`. Another three are for webinars: `IsPanelistCanChooseBO`, `IsAttendeeCanChooseBO` and `IsAttendeeContained`. The Zoom plugin's breakout rooms example in Anthropic's knowledge-work-plugins repository sets all six to `true`.

```cpp
// Participant permissions
option.IsParticipantCanChooseBO = true;      // Participants can self-select room
option.IsParticipantCanReturnToMainSessionAtAnyTime = true;
option.IsAutoMoveAllAssignedParticipantsEnabled = true;

// For webinars
option.IsPanelistCanChooseBO = true;
option.IsAttendeeCanChooseBO = true;
option.IsAttendeeContained = true;
```